**Q: Zoom Cobrowse, agent join fails with error 30308. Cause?**

Look at where your PIN came from. `Pincode is not found` / error `30308` is what the Zoom plugin's Cobrowse preflight runbook (in the anthropics/knowledge-work-plugins GitHub repository) lists as the common symptom of using the wrong PIN source. The only user-facing PIN should be the one delivered by the customer SDK's `pincode_updated` event, and the agent has to join with exactly that value. Provisional or debug PIN values from backend records should never be shown. If the source is correct and the agent still cannot find the PIN, the runbook's decision tree names wrong session order as the other possibility.